Samir, a sales operations specialist, gave Claude a standing triage role in his team's Slack intake channel by sending a "remember for this channel" message. Later he notices several requests that Claude never touched. None of their authors had tagged `@Claude`.

That matches the setup. In Claude Tag's automatic triage role, the saved instruction begins "when someone tags you on a request", so Claude deduplicates, answers, or routes the requests that tag it. To have untagged posts swept too, Samir pairs the role with a weekly rollup, a routine that Claude runs on a schedule in the channel:

```text
@Claude every Friday at 3pm Eastern, post a digest of this week's requests in this channel, including posts that never tagged you.
```

The triage role handles tagged requests as they arrive, and the rollup covers what remains.